A new IT administrator at a logistics firm has inherited a Claude Tag setup and needs to see where in Slack one particular Bundle is attached, most recent attachments first.

List Bundle Targets, in the Claude platform's beta organization API, answers that question:

```
GET /v1/organizations/claude_tag/bundles/{bundle_id}/targets
```

It returns the Slack channels and Slack workspaces that the Bundle is attached to, ordered newest first by `created_at`, so the latest attachments are at the top.

One limit affects how he reads the result. The list covers only channels and workspaces that his organization owns. If the Bundle is attached to anything else, no Bundle Target, the object representing an attachment, exists for it, and it does not show up. The list is the set of attachments to places the firm owns.